Setting up a new file for a piano-tuning service's C# scheduler, a developer is unsure which namespace `MessageCreateParams`, `InputSchema` and `Model` should each come from. Her instinct is to point all three at the beta namespace.

The documented example for the C# SDK's beta tool runner, the helper that runs Claude's tool calls in a loop, splits them. `MessageCreateParams` and `InputSchema` are aliased to their beta versions in `Anthropic.Models.Beta.Messages`, while `Model` is aliased to the non-beta `Anthropic.Models.Messages.Model`.

```csharp
using System.Text.Json;
using Anthropic;
using Anthropic.Helpers.Beta;
using Anthropic.Models.Beta.Messages;
using MessageCreateParams = Anthropic.Models.Beta.Messages.MessageCreateParams;
using InputSchema = Anthropic.Models.Beta.Messages.InputSchema;
using Model = Anthropic.Models.Messages.Model;
```

With that header, the request selects Claude Opus 5.6 as `Model = Model.ClaudeOpus5_6`. The same block brings in `Anthropic.Helpers.Beta` and `System.Text.Json`, the latter used for the `JsonElement` and `JsonSerializer` code in the tool schemas.